`actor.type` on an Anthropic Compliance API Security posture activity controls which Open Cybersecurity Schema Framework (OCSF) 1.6.0 attributes get filled. With a `user_actor`, map `actor.user_id` to `actor.user.uid`, `actor.email_address` to `actor.user.email_addr`, `actor.ip_address` to `src_endpoint.ip`, and `actor.user_agent` to `http_request.user_agent`. With a `system_actor`, map `actor.service` to `actor.app_name`. Each of these mappings applies to its own actor type only.